Product designers keep a CAD modeling assistant on the Claude API open all day, and the conversation grows very long. The developer has been deleting the oldest messages by hand, which loses dimensions agreed that morning.

Compaction is the platform's feature for long sessions. It replaces older turns with a summary that the model writes on the server. Writing that summary is itself a generation and takes time, so for latency the main question is which turn has to wait for it; the aim is a wait that no designer sits through.

After compaction the model sees the summary rather than the original turns. The developer checks recall on an eval, for instance by asking late in a session for a wall thickness set near the start. If the requests also use a message thread (`thread`), check whether it excludes compaction; if so, measure the two as alternatives.